A platform lead at a logistics firm is drawing a diagram of how his company's own encryption key relates to its Claude API workspaces. He has sketched the key record as a possession of one workspace and assumes its details can be swapped whenever he likes.

The diagram needs two corrections. In the Claude API, the record is an `ExternalKey` object, a CMEK external key config that belongs to the caller's organization. Its scope is the organization, and workspaces attach to it. As soon as any workspace references the config, the provider fields become effectively immutable, because data that is already encrypted needs that config to be decrypted. The Update External Key endpoint, `POST /v1/organizations/external_keys/{external_key_id}`, reflects this: after a workspace references the config, it will not change `provider_config` or `geo`, although `display_name` can still be edited.